A helper function that always attaches `display`, `block_binding`, or `budget_tokens` to the thinking settings will fail on any Claude API request that turns thinking off. Each of those three fields triggers a 400 `invalid_request_error` in that case. The helper has to drop them and send a single key. For Claude Opus 5 or Claude Haiku 5.5, that key is `type` with the value `"disabled"`. For Claude Sonnet 5.5, the value is `"between_tools"`:

```json
{
  "thinking": {"type": "between_tools"}
}
```